A recruiter drafting job descriptions for finance and sales openings asks what to look for now that staff outside engineering can make their own software. Kareem Amin, co-founder and CEO of Clay, gave his company's answer in "The Claude Code guide for startups" (August 20, 2026). Clay hires tinkerers.

Amin said Clay is not running away from having non-technical employees contribute and is instead going toward it. His reasoning was: "Our take is every role is becoming an engineering role because you can build software for it… so we hire people who are tinkerers, who are interested in building". This is Clay's view as Amin stated it. A recruiter who adopts it would look for candidates with an interest in building things, whatever the job title on the opening.